**`notifications/cancelled` and the MCP transports**

`notifications/cancelled` is the only notification that a client sends in the core Model Context Protocol (MCP), revision 2026-07-28, and it is used only on the stdio transport. As a result, this revision of the core protocol defines no client-to-server notifications over Streamable HTTP. On that transport no `notifications/cancelled` message is expected, because closing the Server-Sent Events (SSE) response stream is itself the cancellation signal.